**Q: My MCP tools wrap a third-party API. Rate limiting is the main way to keep costs down, isn't it?**

Not according to the abuse-protection reference in the `build-mcp-app` skill of Anthropic's `mcp-server-dev` plugin. For tools that wrap a third-party API, it calls caching the primary cost control: an in-process LRU (least recently used) cache keyed on the normalized query. The TTL, or time an entry lives, should be hours, and the key should contain no secrets. Repeat queries then become free, and the cache absorbs thundering-herd load, where many requests arrive at once. In the reference's words, "Rate limits are the safety net, not the first line."